An IT administrator discovers that employees across three offices have each rigged up their own AI routines. She cannot inspect any of them, and when someone finds a better approach it stays on one laptop.

Anthropic's Claude Cowork deployment guide calls this shadow AI: when individuals adopt AI tools without oversight, the result is dozens of private workflows nobody can see, audit or improve. Its recommendation is to provision plugins at the admin level.

The guide credits admin-provisioned plugins with three benefits. They bring consistency across teams. They put security controls in place from the first user. They also give the organization a single place to push updates when a workflow improves. For this administrator, that means she provisions Claude Cowork plugins centrally for the teams, and a later improvement to a workflow is pushed out from that one place.